**Lab exercise: from an empty shell to your organization's name**

*Goal.* Obtain an access token with the `org:admin` scope and read your organization's ID and name through the Claude Admin API. You need the latest `ant` CLI.

*Task 1.* Put these steps in order: export the token, sign in, list profiles, unset the API key variable.

*Solution.*

```bash
ant profile list
unset ANTHROPIC_API_KEY
ant auth login --profile admin --admin
export ANTHROPIC_AUTH_TOKEN=$(ant auth print-credentials \
  --profile admin --access-token)
```

The third line has a side effect beyond this terminal. It activates the `admin` profile for your other shells too, and clients there that rely on the active profile can act as an admin until you switch back.

*Task 2.* Explain why the second line matters.

*Solution.* A set `ANTHROPIC_API_KEY` wins over the token for both the SDK's default client and the CLI. With the key unset and `ANTHROPIC_AUTH_TOKEN` exported, both send the token on each call in this shell, no matter which profile is active.

*Task 3.* Call the organization info endpoint from Python.

*Solution.*

```python
import anthropic

client = anthropic.Anthropic()

organization = client.organization.retrieve()

print(f"id: {organization.id}")
print(f"name: {organization.name}")
```

No credential appears in the code, because the default client picks it up from `ANTHROPIC_AUTH_TOKEN`.

*Task 4.* Name the entry point that replaces `client.organization` in Go, Java, PHP and the CLI.

*Solution.* Go uses `client.Organization`, as C# does. Java uses `client.organization()`, as Rust does. PHP uses `$client->organization`. On the command line, the group is `ant organization`.